**"Sync automatically" and its webhook**

"Sync automatically" is a setting for GitHub-synced organization plugin marketplaces on Claude's Team and Enterprise plans, and turning it on creates a webhook in the repository. It can show "Cannot access repository" for two likely reasons. Creating the webhook requires admin-level access to the repository through your personal GitHub connection. Also, on older installations of the Claude GitHub App, a repository or organization admin has to approve the Webhooks (Read & Write) permission.